**Preparing a new Claude Code worktree for development**

Since a new Claude Code worktree (a separate git working directory with its own files and branch) begins as a fresh checkout, plan to set up its environment. There are two ways to do so: have Claude install the dependencies, or go to the worktree's folder under `.claude/worktrees/` and run your project's setup there by hand. Gitignored files such as `.env` have their own mechanism. To have them brought into each new worktree without manual copying, add a `.worktreeinclude` file.